**One hour against a 2–6 hour build**

A typical full-stack build takes 2–6 hours, according to LEARNINGS.md for the long-horizon coding agent demo (`anthropics/riv2025-long-horizon-coding-agent-demo`), yet sessions were limited to 1 hour. The short limit did not come from the Python code, whose fallback is `7.0` if no env var is set. It came from the Makefile, which overrode that fallback. The variable responsible is `SESSION_DURATION_HOURS`, and the documented fix replaces this default:

```makefile
SESSION_DURATION_HOURS ?= 1.0
```

with this one:

```makefile
SESSION_DURATION_HOURS ?= 7.0
```